Qualifying inbound demand and building outbound pipeline both go through Claude first at Anthropic, John Albert wrote on August 7, 2026. Those two motions come at the start of a sale, and the people responsible for them are business development reps (BDRs). Albert holds that job at Anthropic and made the statement in "How Anthropic's business development team uses Claude to run inbound and outbound at scale."